A solar installer wants a traffic-light badge beside each bulk job in which an agent reviews site-survey reports: one colour for working, one for on hold, one for over. The developer was about to infer these from how recently any activity appeared.

Inference is unnecessary as a first resort. Such a job is a dynamic workflow run in Claude Managed Agents (beta), and three status events on the primary thread's stream describe its state. `workflow_run.status_running` says the run is executing, `workflow_run.status_idle` says it is paused, and `workflow_run.status_ended` says it is over.

The running and idle events carry the `workflow_run_id`, which tells the tool whose badge to update. The ended event carries that ID plus a `result` describing the outcome. The first two colours can be out of date after an interrupt, when a pause or a resume might not send its event.